**Sample requests for study and for work**

For practice, a user might type "Turn my study notes into a kahoot I can practice with", or start from a text with "Make a 10-question game from this article". Workplace requests include "Create a quick knowledge check for my team", "Build an onboarding kahoot for new employees", and "Create an icebreaker game for a team meeting". All five are onboarding prompts suggested by the Claude marketplace listing for the Kahoot! plugin, where a kahoot means a ready-to-play multiple-choice activity.